Resuming a carried workflow in Claude Code now passes through an approval step, namely the approval of the Workflow tool, in place of running the workflow from the handoff file. Version 2.1.300 made this switch, and the kind of session it applies to is the background session.